Dr. Thomas Kelly, Co-Founder and CEO of Heidi Health, names two Anthropic products in his testimonial on the Claude healthcare solutions page. He says Claude's Agent SDK "has unlocked a step-change in how we operate" by converting rigid research processes into adaptive, compliant agents that scale across the organization. Claude Code, he adds, streamlines Heidi Health's end-to-end development workflow, and the company is seeing faster execution, better alignment and a significant uplift in overall team productivity.